A trend takes off among players, and a campaign manager knows that by the time her team builds an ad around it, the moment may be gone. Papaya, a customer of Sett, the company that produces playable ads with Claude, described a shorter cycle. Daniel Fridman, Performance Lead at Papaya, said in Anthropic's case study that Sett "helped us test bold ideas, adapt to new trends, and stay ahead of the game. What used to take weeks or even months now takes days." He also said, "Creative is the fuel for growth, and Sett makes sure you never run out." Playable ads are interactive mini-games used to acquire users for mobile games.